Nathan LaFreniere and other contributors hold the 2014 copyright named in one license file of the anthropics/anthropic-sdk-typescript repository on GitHub. That notice opens a BSD 3-Clause License, and the code it accompanies is a query string library: a TypeScript rewrite of qs called neoqs. The repository carries neoqs as a vendored version, an in-repository copy, which lives in the directory `src/internal/qs` alongside the file `LICENSE.md`.